Anthropic's article "The path to an AI-native SDLC" gives three pieces of advice for running a team's first change through a new process. Each step should be prompted by hand at first, and the steps that work reliably are then automated. A policy should be written as a skill before it is enforced. A hook should be used for each rule that has no exceptions.